**Q: `meetingUUID` vs `parentUUID` in the Zoom Apps SDK. Difference?**

`meetingUUID` identifies the room the user is in, and `parentUUID` identifies the original meeting. The breakout room guide in the Zoom plugin for Claude (in `anthropics/knowledge-work-plugins`) describes them this way:

| Property | Description |
|---|---|
| `meetingUUID` | Unique per room (changes when moving to breakout) |
| `parentUUID` | Original meeting UUID (available in breakout rooms) |

When a participant moves into a breakout room, the `meetingUUID` that the app reads changes. The `parentUUID` links all the breakout rooms to the main meeting, so two users in different breakout rooms see different `meetingUUID` values but share one `parentUUID`.